**3650 days and 90 days: telling the MCP tunnel certificates apart**

One certificate lasts 3650 days and the other 90 when a Claude Platform MCP tunnel (research preview) is set up manually with `openssl`; both use RSA 2048. The shorter-lived one has `CN=${TUNNEL_DOMAIN}`, is signed by your CA, and is what the proxy config loads as `tls.crt` with `tls.key` from `data/`. The longer-lived one is the self-signed CA, with `CN=mcp-tunnel-ca` and its key in `data/ca.key`. Only the CA certificate is registered in the Claude Console, and its path is `data/ca.crt`.